Every plugin update at Ingrid's engineering consultancy gets a trial run by two senior staff before the rest of the team receives it. She distributes the company's plugin marketplace, a catalog that plugins are installed from, through the managed `extraKnownMarketplaces` setting in Claude Code, and she wants updates to stay on her schedule.

She needs an explicit opt-out. Claude Code 2.1.331 (November 23, 2026) announced that in a future release, on or after November 30, 2026, plugin marketplaces in managed `extraKnownMarketplaces` would auto-update by default.

To keep a marketplace out of that default, she sets this on its entry:

```json
"autoUpdate": false
```

The opt-out works one marketplace at a time. If Ingrid manages several, each entry she wants held back needs the line, and the rest follow the announced default.